**No outbox needed for chat messages**

Queuing what a user types until the last tool call returns is the wrong design for some Claude Managed Agents chat clients. If the session was created with async tools, the agent is able to reply while its calls are still in progress, and a queue only delays that reply. Without async tools the agent does nothing else until its calls have results, so check the session's `async_tools` field if your code did not create it. With the setting enabled, pass each message on at once through `events.send`.